**Making Claude Code install an organization's plugin**

For Claude Code to install a plugin on developers' machines, it needs to know about the organization's marketplace and which plugins to install from it. Registering the marketplace is the job of `extraKnownMarketplaces`, and installing from it is the job of `enabledPlugins`. A Team or Enterprise organization has three ways to get these keys onto machines: a `managed-settings.json` file, an MDM policy, or server-managed settings. This rollout route is called Claude Code managed settings.